The `https://` scheme gives Model Context Protocol (MCP) clients a second way to obtain a resource. In the 2026-07-28 specification, when a resource's `uri` uses that scheme, the client may fetch the resource directly from the web. This is an alternative to the usual route of sending the server a `resources/read` request, and it is a choice for the client, not a requirement.